**How do I get Claude out of a Slack channel and keep it quiet there if someone re-adds it?**

To remove Claude Tag from the channel, run this there:

```
/remove @Claude
```

To stop it responding even if it's added again, turn off the **Enable Claude Tag in this channel** switch for the channel's scope (the channel or wider level that the setting applies to) in the Claude Tag settings at `claude.ai/admin-settings/claude-tag`.

Your **Slack** page may instead show a single **Respond in channels** switch with no per-channel switches. In that case, remove Claude from the channel and add a blocked channel pattern for the channel's name.